A recruiting-software vendor serves Claude to many employers, and one employer is about to deploy a bucket in its own AWS account. The employer asks how the roles can be limited to calls made on its behalf, and not those for the vendor's other customers.

The Enterprise Frontier Safeguards (EFS) CloudFormation template handles this through the external id, a value checked on every assume-role call:

```yaml
sts:ExternalId: {"Fn::If": [HasUserProfileId, {"Fn::Sub": "anthropic-efs:${OrganizationId}:${UserProfileId}"}, {"Fn::Sub": "anthropic-efs:${OrganizationId}"}]}
```

When the stack has a `UserProfileId`, the required value is `anthropic-efs:${OrganizationId}:${UserProfileId}`, and the roles accept only calls Anthropic makes for that customer. Without one it is `anthropic-efs:${OrganizationId}`, which covers calls for the whole organization.

The employer therefore gets its user profile ID, which starts with `uprof_`, from the vendor and adds `UserProfileId=` with that value to the deploy command. `OrganizationId` is the Anthropic organization id, not the AWS Organizations id.